**Q: Auditing our old Claude Code setup. Does `CLAUDE_CODE_OPUS_4_6_FAST_MODE_OVERRIDE` still do anything? And do shell cleanup handlers run when a background session is stopped?**

The variable does nothing now. Claude Code 2.1.160 removed `CLAUDE_CODE_OPUS_4_6_FAST_MODE_OVERRIDE`, and the environment variable is a no-op from that version on.

Cleanup handlers were addressed in the same release. When a background session is torn down, whether by `claude rm`, by `stop` or by an idle reap, Claude Code 2.1.160 sends the SIGTERM signal to running shell subprocesses before it sends SIGKILL. Sending the signals in that order is what lets the subprocesses' cleanup handlers run.